The eval for a Claude-powered recipe assistant has plateaued. Its developer tried skimming the summary stats and guessing why the last few dozen cases fail, but a score of zero looks the same whatever caused it.

In the `/claude-api hillclimb` workflow for tuning a Claude app against a fixed eval, a stalled loop gets a categorization round. The work goes to a fresh analyzer subagent, spawned with the same isolation as the analyzer used in normal rounds. Its input is every remaining failure in the train split, meaning the cases that are read while iterating, as opposed to the test cases that decide the result. Its job is to place each failure in a root-cause bucket. To do that it reads each transcript far enough to tell which cause applies, so a recipe case that timed out is separated from one where the model lacked a fact.